Farida's script takes contractors off a team in her agency's Claude organization when a project ends. She copied the shape of her call for adding people, passing the team's ID first and the person's ID second, and Python rejects the call.

The fix is the argument order. In the Anthropic Python SDK, the beta method that removes a user from an RBAC (role-based access control) group has the signature `client.beta.organization.rbac_groups.members.remove(user_id, *, rbac_group_id)`. The user's ID comes first, and `rbac_group_id` must be passed by keyword. This differs from `members.list` and `members.add`, which start with `rbac_group_id`. The call sends DELETE /v1/organizations/rbac_groups/{rbac_group_id}/members/{user_id} and returns a `BetaDeletedRBACGroupMember`. With `client` as the SDK client, the working version is:

```python
removed = client.beta.organization.rbac_groups.members.remove(
    user_id,
    rbac_group_id=rbac_group_id,
)
```